**Which Claude models do compaction? I thought it was Opus only.**

It covers more than Opus. Compaction, the beta Claude API feature that summarizes earlier context server-side when input tokens reach a trigger (150K by default), is supported on these models:

- Claude Fable / Mythos 5, 5.1 and 5.2
- Claude Opus 4.6 and later
- Claude Sonnet 4.6 and later

So `claude-opus-5-6`, `claude-sonnet-5-6` and `claude-fable-5-2` all qualify. If you run a high-volume chat workload on Sonnet, you can keep it there, provided the version is 4.6 or newer. The beta status applies on every model in the list.